**Closing detail views and finding command warnings in Claude Code**

To close the workflow, diff or background tasks detail view in Claude Code, press Esc, because version 2.1.203 took that job away from the left arrow on July 7, 2026. The same version quit printing "claude command missing or broken" warnings at startup. To see them after that change, run `/status` or `/doctor`.